Six `SELF_HOSTED_AGENT_PROXY_*` environment variables configure the example Kubernetes pod for Claude Code's self-hosted Agent Proxy. Four of them point to files: the Agent Proxy key, the interception certificate authority (CA), the TLS certificate and the TLS private key. The other two set addresses: port 8443 for the listener that runners connect to, and port 8081 for the health listener.

```yaml
env:
  - name: SELF_HOSTED_AGENT_PROXY_KEY_FILE
    value: /etc/agent-proxy-key/agent-proxy-key
  - name: SELF_HOSTED_AGENT_PROXY_CA_FILE
    value: /etc/agent-proxy-tls/interception-ca.pem
  - name: SELF_HOSTED_AGENT_PROXY_TLS_CERT_FILE
    value: /etc/agent-proxy-tls/tls.crt
  - name: SELF_HOSTED_AGENT_PROXY_TLS_KEY_FILE
    value: /etc/agent-proxy-tls/tls.key
  - name: SELF_HOSTED_AGENT_PROXY_LISTEN_ADDR
    value: ":8443"
  - name: SELF_HOSTED_AGENT_PROXY_HEALTH_ADDR
    value: ":8081"
```